Claude for Manufacturing, Anthropic's plugin of skills for plant work, does not require its users to memorize commands. A user describes what they need, and the matching skill picks up the request. According to the plugin's README, every skill that would change something pauses first, so nothing is applied, sent or written to the plant's systems without the user's approval.